Claude has already been switched off in a greenhouse supplier's old seedling-orders Slack channel, and the resource's protection flag is off. Even so, the Terraform removal ends in a bare `400` that carries no error code, and the developer is about to toggle `enabled` once more.

Toggling won't change the result. In the Claude Tag API, a beta for Claude Enterprise organizations, a `400` with no code on removal means that the channel has a setting that stops the API from removing it. This differs from `slack_channel_enabled`, the code returned when Claude being on is the obstacle.

The way out has two parts. Stop managing the channel in Terraform, using a `removed` block or running `terraform state rm` before deleting the `anthropic_beta_claude_tag_slack_channel` block. Then ask an organization owner to remove the channel in claude.ai.